**Our internal runbook quotes the Claude Code error as `spend limit reached (daily; resets 2026-08-09 00:00 UTC)`, but people now report different wording. Is it a different error?**

It is the same spend cap message from the Claude apps gateway, in an older format. From v2.1.225 until v2.1.319 on the gateway server, the message named the cap's period and its reset time, which is where `daily` and the UTC timestamp in your runbook came from. The version that matters here is the gateway server's.

The wording people see now looks like this:

```text
spend limit reached · resets Nov 30, 4pm (America/Los_Angeles)
```

Both forms mean that the user reached a spend cap set by the gateway operator.